**Q: I want CI results in Slack, but I don't want to be pinged every time a build passes. How do I phrase that for Claude?**

Tell Claude Tag to post every result but tag you only on failure:

```text
@Claude watch PR #482 in acme/data-pipeline. When CI finishes, post the result here, and tag me if anything failed.
```

The closing clause, "tag me if anything failed", works as a filter. A green run appears quietly in the thread, where you can read it whenever you like, and you get interrupted only when something fails. Replace the PR number and repository with your own. The pull request can be one that Claude opened or one that a person opened.